Claiming that a machine learning system recommends, classifies or predicts describes a function. If an AI/ML disclosure stops there, without the specific technical means by which the computer carries out that function better, it draws a red flag (🔴) for US subject-matter eligibility under § 101. That rule belongs to Screen 3 of `/ip-legal:invention-intake`, the skill that Anthropic's claude-for-legal repository ships in its ip-legal plugin to triage invention disclosures.